Turning off thinking, which has Claude respond without up-front reasoning on models that allow it, is a stable feature. It is stable on the Claude API, Amazon Bedrock, Amazon Bedrock (bedrock-runtime), Claude Platform on AWS, Claude Models on Google Cloud in both the Anthropic managed and Google managed forms, and Microsoft Foundry. The feature is eligible for zero data retention, and restrictions apply to Covered Models.